Pointing a Java application at Claude Platform on AWS, the Anthropic-operated access to Claude through AWS, is done by setting a backend on the `AnthropicOkHttpClient` builder:

```java
AnthropicOkHttpClient.builder().backend(AwsBackend.fromEnv()).build()
```

That line depends on `import com.anthropic.aws.backends.AwsBackend;`. The build needs two dependencies with matching version numbers: `anthropic-java` and the AWS artifact, `com.anthropic:anthropic-java-aws`.